# How to Troubleshoot the Zoom Meeting SDK on Android with the Zoom Plugin

The Zoom plugin is a Claude plugin for planning, building and debugging Zoom integrations, kept at `partner-built/zoom-plugin` in Anthropic's `knowledge-work-plugins` GitHub repository. Its guidance for Android Meeting SDK problems can be followed as a short procedure.

**Open the entry point.** The plugin's file `skills/meeting-sdk/references/android.md` exists as a stable link target for Android Meeting SDK questions. It tells readers to start at `../android/SKILL.md`, and it adds a few pieces of practical guidance of its own.

**Confirm that a basic join works.** The guidance reads: "Verify you can join a meeting with default UI first." A developer working on an Android integration should therefore check that joining a meeting succeeds with the default user interface before moving on to anything else.

**Gather the evidence.** Collect the logs and the specific error code. The reason the plugin's reference gives is that many issues are version or parameter mismatches.

**Send signature errors to their own document.** When the question is about "Invalid signature," the reference says to use `signature-playbook.md`.

As an example, suppose an Android app fails to join a meeting and reports "Invalid signature." Following this guidance, the developer would test the join with the default UI, save the logs along with the exact error code, and then turn to `signature-playbook.md`, which is the document the plugin names for that error.